**Briefing: Cube Software in the Claude marketplace**

Cube Software is a listing in the Claude marketplace on claude.com. It brings financial context from Cube into Claude so that users can analyze performance, model scenarios and move decisions into action. Cube calls itself "the agentic FP&A platform that helps finance teams shape what happens next," where FP&A stands for financial planning and analysis.

**How the connection works.** Claude reaches Cube through the Cube MCP server. MCP is the Model Context Protocol, and the server gives Claude a set of tools for working with Cube. According to the listing, Claude works directly on the customer's governed Cube data, so each answer and each change relies on the same definitions, models and numbers that the finance team already trusts. The listing also says that the user's Cube permissions are enforced on every request.

**What Claude can explore.** Through the server, Claude can look through the customer's financial model in Cube. That covers companies, the chart of accounts, and dimensions. The listing names Department, Entity, Product, Time and Scenario as examples of dimensions.

**What Claude can analyze.** The listing names six kinds of performance analysis:

- budget vs. actuals
- forecast variance
- opex (operating expenses) by department
- revenue and margin by product
- headcount vs. plan
- cash burn

Exploring the model and analyzing performance both appear in the listing under the heading "Understand what is happening." A second heading, "Evaluate what should change," covers scenario modeling and extending the model.